**What to return when someone presses "Skip"**

Kwame is wiring up a setup wizard for a backend generator. The agent asks "Which database should I use?", a tester dismisses the question, and Kwame is unsure what his handler should send back.

In the TypeScript Agent SDK, that question comes from the built-in `AskUserQuestion` tool, and his `canUseTool` callback reports the skip through its return value. The callback returns `behavior: "allow"` with an `updatedInput` that passes the original `questions` through, describes the skip in `answers` and marks it in `annotations`. Both `answers` and `annotations` are keyed by the question text.

```typescript
return {
  behavior: "allow",
  updatedInput: {
    questions: input.questions,
    answers: { "Which database should I use?": "The user skipped this question" },
    annotations: { "Which database should I use?": { unanswered: "skipped" } }
  }
};
```

Kwame includes the `unanswered` annotation only when `SDKSystemMessage.capabilities` lists `ask_user_question_unanswered_v1`. It is what distinguishes a skip from an answer in `tool_use_result`.